The Claude for Financial Advisors plugin is made of skills and agents that are instructions, not code. Only some of its guardrails are structural. The subagents that parse files are allowlisted to read-only tools, and the subagents that read from connectors (the links to third-party systems a firm uses) are denied shell, file-write and web tools. The plugin's remaining guardrails rest on the model following its instructions rather than on the runtime.